**My docs live in a sibling folder next to my code. How can Claude Code work with both?**

List the sibling folder in `permissions.additionalDirectories`. Claude Code treats each path in that array as an extra working directory, which gives Claude file access beyond the directory where you launched it. The key has no value by default.

```json
{
  "permissions": {
    "additionalDirectories": ["../docs/"]
  }
}
```

Don't expect the added folder to bring its own setup along, though. Most `.claude/` configuration inside these extra directories is not discovered, so adding `../docs/` grants access to its files without loading the bulk of any Claude Code configuration stored there.